**Two attempts, one grade, both billed**

Consider a runner that automatically repeats any eval case that fails. Case 17 of a Claude API test set fails its first attempt and passes its second, leaving two grades for one slot. The choice between them should be made deliberately, and the usage from both attempts belongs in the totals. Absent a reason to decide otherwise, case 17 goes down as failed, because success came only on the re-run. This default is called strict.